**Why a task shows as blocked in a Claude Code agent team**

When an entry in an agent team's task list appears as blocked, other tasks that it relies on haven't been completed yet. You don't have to clear the status by hand, since Claude Code lifts it once a teammate finishes the prerequisite work. In the meantime, either you or the lead session may assign the blocked task to a teammate. The mechanism behind this is task dependencies, part of the shared task list in the experimental agent teams feature, which you enable with `CLAUDE_CODE_EXPERIMENTAL_AGENT_TEAMS=1`.